# How to set up a zoom tool for Claude in Python

These steps follow the Claude Cookbook zoom tool, which crops and magnifies image regions at Claude's request. They use the Anthropic Python SDK in a notebook.

**1. Install the packages.** The kernel may need a restart before it picks up the updated packages.

```python
%pip install -q anthropic pillow matplotlib
```

**2. Create the client and choose the model.**

```python
from anthropic import Anthropic
from PIL import Image as PILImage

client = Anthropic()
MODEL = "claude-fable-5"
```

**3. Resize the image before you send it.** Anthropic's public docs include a reference implementation named `resized_size()`. Pre-resize with it so that a pixel coordinate emitted by Claude points to the same pixel in the image you hold, a 1:1 mapping.

**4. Define the tool.** You implement the zoom tool yourself. Claude calls it as `zoom(x1, y1, x2, y2)`, and the four values are absolute pixel coordinates. Your `handle_zoom()` function takes that rectangle from the full-resolution original and returns an enlarged crop that fills the image budget, meaning the size limit that the model has for one image. The tool is self-contained, so it can be lifted into another project.

**5. Write the agentic loop.** This is the code that runs each zoom call, returns the crop to Claude and continues until an answer arrives. Include stop-reason handling, which means checking why each response ended. That check is what keeps a long turn with heavy thinking from being cut off with no sign that anything went wrong.